A board-game community site sends two kinds of content to Claude Platform: rulebooks hosted at web addresses and house rules that players type into a form. Its Java service writes each one to a temporary file before uploading, then has to clean those files up.

The temporary step can go. In the Anthropic Java SDK, `MultipartField.<InputStream>builder().value(...)` takes an `InputStream`, so a URL stream or in-memory bytes can be passed directly, along with a filename and a content type:

```java
MultipartField<InputStream> rulebook = MultipartField.<InputStream>builder()
    .value(URI.create("https://example.com/path/to/file").toURL().openStream())
    .filename("document.pdf")
    .contentType("application/pdf")
    .build();

MultipartField<InputStream> houseRules = MultipartField.<InputStream>builder()
    .value(new ByteArrayInputStream("content".getBytes()))
    .filename("document.txt")
    .contentType("text/plain")
    .build();

FileMetadata uploaded = client.files().upload(
    FileUploadParams.builder().file(rulebook).build());
```

`MultipartField` comes from `com.anthropic.core`. The typed house rules are uploaded the same way, with `houseRules` passed to `.file(...)`.